A 503 error on a request for local sessions (Claude sessions running on users' machines) in a Claude Enterprise organization can come from a single session. If that session's user-set labels, such as a cost code, can't be read, the entire request fails with that status. An integration should back off and send the request again. The labels involved are the `tags` object that all three Compliance API local session endpoints return.